**We only ever use our own org's key. Can we ignore all this?**

*Single Claude organization, no outside credentials anywhere. Our Managed Agents sandbox code runs with `limited` networking, and I figure the API restrictions are somebody else's problem.*

They can still reach you. In Claude Managed Agents (beta), a key from the session's organization, the one that runs the session, helps only with some calls from a limited cloud sandbox. Reading a session with that key is not affected. Deleting a memory store with the same key fails, because certain calls are rejected whichever organization owns the key. Review what each sandbox call does, and move the affected ones out of the sandbox. Many affected calls are accepted before December 14, 2026, so finish before then.